A computer science lecturer is asked by final-year students which abilities will still count when AI writes much of the code. One employer's answer comes from Joel Hron, CTO of Thomson Reuters, in Anthropic's July 8, 2026 article. "The act of writing lines of code is no longer the job," he said of his engineers. In his view the skills that matter most now are systems thinking, judgment and taste. Hron sees the same pattern spreading past engineering. He said AI is making people "more T-shaped," meaning able to reach across product, design and finance instead of staying in one lane. He regards this change to the work itself as deeper than the gains that show up in engineering measures.